**`jwks.type` and its companion fields**

`jwks.type` picks the key source mode for a federation issuer in Claude Platform's Workload Identity Federation, which determines how Anthropic gets the public keys that verify the issuer's JWT signatures. The values are `discovery` (the default), `explicit_url` and `inline`:

```json
{ "type": "discovery", "discovery_base": "https://..." }
{ "type": "explicit_url", "url": "https://..." }
{ "type": "inline", "keys": [...] }
```

Companion fields belong to one type each and are mutually exclusive. `discovery` and `explicit_url` additionally accept an optional `ca_cert_pem` string for issuers serving TLS from a private CA.